**I run Claude Code headless on a host nobody watches. What can I do about permission prompts that no one will ever answer?**

Pass the flag that Claude Code 2.1.259 added for unattended headless hosts:

```
--permission-prompts none
```

With it, anything that would have raised a prompt is denied automatically. The flag does not replace your permission mode: the active mode, auto mode included, keeps making its decisions.

Version 2.1.259 also added something for scripts that check plugins. The `claude plugin validate` command gained a `--json` option that produces a machine-readable validation report:

```
claude plugin validate --json
```